An Amazon S3 bucket can be activated successfully and still be refused when you try to connect a workspace to it. One cause, in the Enterprise Frontier Safeguards beta on Claude Platform, is that someone changed the bucket's default encryption key following activation, while the bucket was not yet in use by any workspace. The refusal happens because Anthropic repeats its check of customer-owned storage at a later step: the Admin API attach request.